A note holding a client's formatting preferences has vanished from the memory store behind Aryeh Ozturk's copywriting agent. He still has the note's ID in an old log line and wonders whether it is now useless.

The ID still works. In the Claude API, a memory's `mem_...` ID stays valid after deletion, and the beta List Memory Versions endpoint accepts it as the `memory_id` query parameter, returning only the versions of that one memory:

```bash
curl "https://api.anthropic.com/v1/memory_stores/$MEMORY_STORE_ID/memory_versions?memory_id=$MEMORY_ID" \
    -H 'anthropic-version: 2026-10-21' \
    -H 'anthropic-beta: agent-memory-2026-07-22' \
    -H "Authorization: Bearer $ANTHROPIC_API_KEY"
```

While that memory's versions are retained, the results include the version whose `operation` is `deleted`. Its `created_at` tells Aryeh when the note was removed. The condition matters: he sees only versions that are still retained.